League's automatic prompt-rewriting system, built with Claude to fix low-scoring AI agents in the healthcare company's member experiences, is in CEO Dan Galperin's words "a small machine-learning system" and not a feature. He gave Anthropic three reasons. It has to turn a critique of a bad answer into an actual edit. It has to be stopped from writing a prompt that aces the test cases but fails on real work. And it spans four codebases in two languages.